Claude Mythos Preview was announced by Anthropic on April 7, 2026 as part of Project Glasswing. It was made available as a gated research preview, and the work it was meant for was defensive cybersecurity. Access was invitation-only. The announcement pointed to https://anthropic.com/glasswing for both the preview and the project it belonged to.